**Why Claude Code may decline to restart or switch renderers**

Background work that is still running can block two actions in Claude Code. A restart attempt is refused with `Can't restart while work is running in the background`, and an attempt to change renderers is refused with `Cannot switch renderers while work is running in the background`. Changing renderers can also be rejected for the session as a whole, in which case Claude Code shows a separate message: `Cannot switch renderers in this session`.